About one message in ten to a freight dispatcher's assistant arrives late, because the dispatcher stopped to phone a driver. The rest come in quick succession, so the developer doubts the occasional gap matters.

It mattered in Anthropic's prompt caching tests, which paused 10% of turns in a 20-issue triage session. The ranking was identical on both models. Cheapest was the 5-minute cache held open by keep-alive requests, at $2.36 USD per session on Claude Fable 5.1 and $2.29 USD on Claude Fable 5.2. The 1-hour cache followed at $2.96 USD and $2.82 USD. The 5-minute cache left alone was the most expensive, at $4.50 USD and $4.16 USD.

For the dispatcher tool on either model, the measured low-cost route is to resend the unchanged prefix with `max_tokens: 0` every 4 minutes, timed from the previous request's start.